**From 4.6 to 5.6: do older Opus versions qualify?**

A team still on a 4.x Opus release may wonder whether it must upgrade before dropping fixed token budgets in favor of reasoning that the model sizes itself. On Microsoft Foundry (hosted on Anthropic) and Claude Models on Google Cloud (Google managed), three 4.x versions already support that mode, called adaptive thinking, via the Messages API: Claude Opus 4.6, 4.7, and 4.8. Three newer versions complete the six, namely Claude Opus 5, 5.5, and 5.6.